# Choosing a value for remoteFileDownloads in Claude Desktop

`remoteFileDownloads` controls which files users can download to their device from an SSH host or from a Code session in WSL. It needs Claude Desktop 5.1231.0 or later. Older versions ignore the value and never offer more than `limited` permits.

**Choose `limited` when users need documents, images, and small text files.** The allowances are:

| Kind of file | Maximum size |
| - | - |
| `.pdf`, `.docx`, `.xlsx`, `.pptx` | 25 MiB |
| Images | 10 MiB |
| Text files | 1 MiB |

**Choose `all` when users need large files or other types.** It removes the size limits and permits every type that Claude Desktop doesn't refuse. It is also the only value under which scripts such as `.js`, `.ps1`, and `.bat` can be downloaded, and that additionally requires Claude Desktop 19.28495.1 or later. Avoid `all` on devices where Claude Desktop is the only program able to reach the host, because there it becomes a route for taking files off the host in bulk. Set `limited` on those devices, in a place that users can't change.

**Choose `none` when no downloads should be offered.** Don't treat it as a security boundary. Users can still open the same files inside Claude Desktop, and Claude can still read them.

**No value fits two goals.** To stop a user from reaching certain files at all, review the SSH user's rights on the host. And neither `limited` nor `all` delivers files such as `.exe` or `.jar`: Claude Desktop keeps a fixed list of types that an operating system can run or act on when opened, and refuses them by extension. Scripts such as `.py` and `.sh` are not part of that list.